# Review notes: OAuth settings for an MCP server used as a Claude connector

The change under review prepares an MCP server for use as a connector in Claude (claude.ai and the desktop app). A third-party identity provider at `https://idp.example.com` signs the tokens. The submitted excerpt of the authorization server metadata and the Python audience check are:

```json
{
  "issuer": "https://your-server.example.com"
}
```

```python
def audience_ok(aud, url_user_typed):
    return aud == url_user_typed
```

**Issuer.** The metadata advertises the MCP host, yet the identity provider signs the tokens. The `issuer` value has to match the signer. Otherwise validation can fail with "Authorization with the MCP server failed."

**PKCE.** Nothing here declares support for PKCE, which protects the authorization code exchange. Claude puts a `code_challenge` with `code_challenge_method=S256` in every authorization request, and a server without S256 PKCE fails at the token endpoint. Confirm the implementation, then add the field that the MCP authorization spec requires so that spec-compliant clients can verify support up front:

```json
{
  "issuer": "https://idp.example.com",
  "code_challenge_methods_supported": ["S256"]
}
```

**Audience.** Keep the check, because the MCP authorization spec requires a server to verify that each access token was issued for it. Change what it compares. Claude sends the RFC 8707 `resource` parameter on authorization and token requests, holding the canonical MCP server URL: path included, lowercase scheme and host, no trailing slash, no fragment, no default port. The authorization server should issue tokens with that audience, and the server should accept it instead of matching the typed text byte for byte:

```python
CANONICAL_URL = "https://your-server.example.com/mcp"

def audience_ok(aud):
    return aud == CANONICAL_URL
```

A different audience-binding mechanism from your token format is acceptable if it confirms that the token was minted for this server and not for another service.